When cloud sessions, such as those from Claude Code, are missing from your Claude usage summary, the date it was saved may be the reason. Sessions are absent from any monthly recap saved before November 24 until that recap is regenerated. To regenerate it on the web or Claude Desktop, open the Reflect page (Free, Pro, Max or Ultra plan, with memory on) and click the refresh icon beside the range dropdown.